An operations lead at a staffing agency that serves corporate clients is reviewing sales plugins for Claude. She does no selling herself, so tools that build or send things matter less to her. Her checklist has two questions: is there a tool about credits, and is there one about activity?

For the Seamless plugin, listed in the Claude marketplace on claude.com under the tagline "Find leads and automate outreach," both items have a match by name. Its listed tools include `get_credits` and `get_activity_feed`. They appear in the same tool list as other names beginning with `get_`, such as `get_campaign_metrics`, `get_email_draft`, `get_lists` and `get_my_companies`.

She can write `get_credits` beside her first question and `get_activity_feed` beside her second. The listing describes Seamless.ai as connecting prospecting, outreach and campaign management for B2B companies, an audience that includes an agency like hers.